Oluwaseun, a site reliability engineer at an online grocery service, knows that his usual admin key won't get him into the identity-federation part of Anthropic's API. His question is where the right credential comes from.

The federation endpoints of Anthropic's beta Organization API, those for issuers, rules and rule workspaces, require an OAuth access token carrying the `org:admin` scope. Such a token has two sources. The first is logging in with the `ant` command and requesting that scope:

```
ant auth login --scope org:admin
```

The second is a workload identity federation (WIF) rule. A token from either route satisfies the requirement, while an Admin API key does not. Oluwaseun runs the login command and uses the resulting token for calls such as `GET /v1/organizations/federation_issuers`.